**I'm building my MCP App in React. Do I need to wire up event listeners in an effect to follow Claude's light and dark mode?**

No, two hooks from `@modelcontextprotocol/ext-apps/react` cover it. `useApp` creates and connects the `App` instance for you. `useHostStyles` applies the host's theme, CSS variables and fonts, then re-applies them whenever the `hostcontextchanged` event fires, for example when the user toggles dark mode.

```tsx
import { useApp, useHostStyles } from "@modelcontextprotocol/ext-apps/react";

function Widget() {
  const { app } = useApp({
    appInfo: { name: "my-app", version: "1.0.0" },
    capabilities: {},
  });
  useHostStyles(app, app?.getHostContext());
  return <div className="card">…</div>;
}
```

The second argument to `useHostStyles` is the host context, the object Claude passes during the connection handshake. Fonts load only if the UI resource's `_meta.ui.csp.resourceDomains` includes `https://assets.claude.ai`.